A misconfigured SCIM mapping in a Claude Enterprise organization can remove people who ought to retain access. One check comes before the sync is applied: if an unusually large portion of the membership is about to be removed, a warning is displayed in the sync preview, where the admin console summarizes pending changes. The right response is to pause there and verify that the removals are intended, and only then proceed.